**I came across `/review-fi-portfolio` while browsing Anthropic's finance repo. What is it, and what would I get out of running it?**

`/review-fi-portfolio` is one of eight commands in the LSEG Financial Analytics Plugin, a partner-built plugin in Anthropic's GitHub repository anthropics/financial-services. The command file is `plugins/partner-built/lseg/commands/review-fi-portfolio.md`. Running it produces a consolidated risk and return report for a fixed income (bond) portfolio. Four kinds of work feed that report: pricing all of the holdings, enriching them with reference data, projecting their cashflows, and stress testing them under interest rate scenarios. The command describes itself as "Review a fixed income portfolio with pricing, reference data, cashflows, and scenario analysis".